Twenty seeded labels make up the set of categories available to a brand newly added to Spy Brands, the competitor ad library in the QuickDesign CLI. Unless the caller overrides the choice with `--category <slug-or-uuid>`, the most specific of those labels is selected automatically while `quickdesign spy add` runs. The selection comes from Claude Opus 4.6, which QuickDesign's backend, known as the BFF, queries as one of its registration steps.